**Q: Where in a Java `Stream` pipeline does the accumulator belong? I'm on the blocking Anthropic client and planned to tack it on at the end, after extracting Claude's text.**

Put it at the front. In the Anthropic Java SDK, `MessageAccumulator` builds a complete `Message` by recording stream events, so for a synchronous stream you add it with `peek()` ahead of the `flatMap` steps, where it records each event.

```java
MessageAccumulator messageAccumulator = MessageAccumulator.create();

try (StreamResponse<RawMessageStreamEvent> streamResponse =
         client.messages().createStreaming(createParams)) {
    streamResponse.stream()
        .peek(messageAccumulator::accumulate)
        .flatMap(event -> event.contentBlockDelta().stream())
        .flatMap(deltaEvent -> deltaEvent.delta().text().stream())
        .forEach(textDelta -> IO.print(textDelta.text()));
}

Message message = messageAccumulator.message();
```

The two `flatMap` calls narrow the events down to text deltas, and `forEach` prints them as they arrive. After the try-with-resources block ends, `message()` returns the accumulated reply. The variable `createParams` holds your `MessageCreateParams`.